The "with and without test" is a check that the skill template in Anthropic's single agent loop kit requires before a skill ships. The author records two numbers: the score with the skill and the score without it. Matching scores mean the skill is deleted. The test is one line in the HTML comment at the end of `skill/templates/skill-template.md`, in the GitHub repository anthropics/single-agent-loop-kit:

```markdown
- With and without test: score with the skill ___, without ___. If they match, delete the skill.
```